**Q: How do I get the `ant` command? Mac at work, Linux at home.**

`ant` is the CLI you use to sign in to the Claude API from your own computer. One install script handles macOS, Linux and Windows Subsystem for Linux (WSL), so this command works on both of your machines:

```bash
curl -fsSL https://platform.claude.com/install/ant.sh | sh
```

If you manage packages on the Mac with Homebrew, this is the macOS alternative:

```bash
brew install anthropics/tap/ant
```

Either route is enough on the Mac, and the curl command is the one to use on Linux. Once it's installed, run `ant auth login` to sign in with your Claude Console account. Your browser opens, and the CLI stores an access token for the workspace you select.